**Bundled resources in Agent Skills and context cost**

Bundled resources are the reference files, data and documentation stored inside an Agent Skill's directory alongside `SKILL.md`, its main instruction file. They consume no context tokens until Claude actually reads them. Authors can therefore be comprehensive and include complete API docs, extensive examples and large datasets. The context cost of any such file begins only when it is accessed.